**Reference card: client-side fallback by platform and model family**

This card shows which Claude versions each platform lists for client-side fallback, the middleware in the Claude SDKs that resends a refused request to your fallback models. Every entry is beta and applies to the Messages API.

| Platform | Fable | Mythos | Opus | Sonnet | Haiku |
| --- | --- | --- | --- | --- | --- |
| Claude API | 5.2, 5.1, 5 | 5.2, 5.1, 5 | 5.6, 5.5, 5 | 5.6, 5.5 | 5.5 |
| Amazon Bedrock | 5.1, 5 | 5.1, 5 | 5.5, 5 | 5.5 | 5.5 |
| Amazon Bedrock (bedrock-runtime) | 5.2, 5.1, 5 | 5.2, 5.1 | 5.6, 5.5, 5 | 5.6, 5.5 | 5.5 |
| Claude Platform on AWS | 5.2, 5.1, 5 | none | 5.6, 5.5, 5 | 5.6, 5.5 | 5.5 |
| Microsoft Foundry (hosted on Azure) | none | none | 5.5, 5 | 5.6, 5.5 | 5.5 |

**The first row stands for four platforms.** Its twelve models are also the list for Claude Models on Google Cloud (Anthropic managed), Claude Models on Google Cloud (Google managed), and Microsoft Foundry (hosted on Anthropic).

**Hosting changes the Foundry answer.** The Azure-hosted option lists five models, fewer than any other platform, and has no Claude Fable, Claude Mythos, or Claude Opus 5.6 entry.

**The two Bedrock rows aren't interchangeable.** Claude Fable 5.2, Mythos 5.2, Opus 5.6, and Sonnet 5.6 appear for Amazon Bedrock (bedrock-runtime) but not for Amazon Bedrock. Claude Mythos 5 runs the other way.

**The Mythos column needs care.** It is empty for Claude Platform on AWS and Microsoft Foundry (hosted on Azure), and Claude Mythos 5.1 is the only Mythos version in both Bedrock rows.